One successful replay of an edited history on Claude Sonnet 5.5 does not show that the edit is safe. Thinking blocks from this model are bound to the conversation that produced them, and changing an earlier message, the tool list or the system prompt fails the Claude API's history-editing check. Whether the 400 is then returned is uncertain as long as `prefix_mismatch_behavior` is left unset. That setting lives in `thinking.block_binding` (beta `thinking-binding-controls-2026-08-01`), and Claude Sonnet 5.5 takes `block_binding` only while thinking is on.